The only brand file on the laptop of a developer building a florist's product-description tool is a 128-pixel square PNG favicon. She wants florists to see the company's mark when the app is shown to them. The florists will pay for their Claude usage through Linked billing, a beta Claude API feature.

The favicon is too small. A logo for the app must be a square PNG or JPEG file, 256 to 2,048 pixels a side, and at most 2 MB. A 1,024-pixel export under that file size would qualify. Until a logo is uploaded, customers see the app's initials.

The two appearance settings in the Claude Console save differently. An uploaded logo saves at once. The homepage, entered on the **Appearance** tab, is saved by clicking **Save changes**, so she clicks it after typing the address.